A developer starting an AI-powered application on the Claude API will often face a design decision: should the application run a sequence of Claude calls fixed in advance, or should Claude receive basic tools and plan the steps itself? The fixed sequence is called a workflow, and the tool-driven design is called an agent. Because each one brings its own benefits and downsides, the better choice depends on the scenario the application has to serve.